A florist's dispatch tool replays its session history from the top whenever it connects. It meets an old request to book a courier and books one, although the result of that request sits further down the same list. The fix is to read results before acting on requests.

The Python reference client for Claude Managed Agents with async tools does this on every connection. It first walks the entire history with `note_result`, which adds the ID of each call that has a result to a set named `closed`. Only afterward does `handle` process events:

```python
history = [e for e in client.beta.sessions.events.list(session.id) if e.processed_at]
for event in history:
    note_result(event)
if any(handle(event) for event in itertools.chain(history, stream)):
    return
```

`handle` acts on a tool-use event only when `event.id not in closed`, so an answered call from the history is neither confirmed nor run again.